"If I give Claude twenty folders of instructions, does it read all of them every time I ask something?" Mei, a developer at a small agency, wanted that settled before she wrote any more of them.

According to Anthropic's guide "Skills explained" (March 5, 2026), it does not. The folders are Skills, which hold instructions, scripts and resources, and they use a staged loading method called progressive disclosure. When Claude encounters a task, it scans the available Skills for relevant matches. Metadata loads first, at ~100 tokens, which is just enough for Claude to know when a Skill is relevant. Full instructions, at <5k tokens, load when needed. Bundled files or scripts load only as required. For Mei, a task that matches one folder brings in the full instructions of that folder, and its scripts come in only if the job calls for them.